**Claude Tag API: status and availability**

The Claude Tag API is a beta, and it is offered to organizations on a Claude Enterprise plan. It is the interface through which an organization's own systems create Claude Tag bundles, add what Claude needs to them, such as credentials and allowed or blocked domains, and attach them to Slack channels. Bundle requests carry the header `anthropic-beta: experimental-claude-tag-2026-10-21`.